Time to first token can be read from the message stream of a TypeScript Agent SDK application that has `includePartialMessages` set to true. The number is in milliseconds and travels on `message_start` events alone, so code should check that it exists before using it. The field is named `ttft_ms` and belongs to the `SDKPartialAssistantMessage` type, whose `type` value is `"stream_event"`.

```typescript
import { query } from "@anthropic-ai/claude-agent-sdk";

for await (const message of query({
  prompt: "Hello",
  options: { includePartialMessages: true },
})) {
  if (message.type === "stream_event" && message.ttft_ms !== undefined) {
    console.log(message.ttft_ms);
  }
}
```